People who triage Safety Case alerts in Enterprise Frontier Safeguards (beta) shouldn't see prompts and responses, so Anthropic recommends dividing access to the Case bucket by prefix. A Safety Case is a request from Anthropic to investigate messages. On Amazon S3, each reader gets `kms:Decrypt` on the bucket's key, `s3:GetObject` on the prefix to be read, and `s3:ListBucket` on the bucket. Some requests under `transcripts/` never become part of a Safety Case, so restrict the listing permission to the prefix with an `s3:prefix` condition.